**When I review code I mostly stare at the added lines and skim the deleted ones. Does the again.md prompt in the pr-review-crew quickstart say anything about deletions?**

Yes. In the pull request review crew from the anthropics/claude-quickstarts repository, `prompts/again.md` tells the agent, for each changed function or branch, to read what the change removed. It names comments, checks, and clean-up or restore steps. The prompt treats each removed item as a promise that the old code made, and it asks the agent to test whether the new code still keeps each one:

```text
read what the change removed (comments, checks, clean-up or restore steps) and test whether the new code still keeps each of those promises, every except and fallback branch included
```

The test therefore has to cover the `except` branches and the fallback branches along with the main path.